The `sonnet` alias in Claude Code v2.1.332 began resolving to Sonnet 5.5 on Google Cloud's Agent Platform and Microsoft Foundry, and to Sonnet 5 on Mantle alone. The same release set two more aliases on Microsoft Foundry: `opus` resolved to Opus 5.5 and `default` resolved to Sonnet 5.5. Later, v2.1.354 changed these aliases again, moving `opus` to Opus 5.6 and `sonnet` to Sonnet 5.6.